`vaults.verify` has the job of authorizing a single request on Claude Models on Google Cloud (Anthropic managed):

```
POST /v1/vaults/{vault_id}/credentials/{credential_id}/mcp_oauth_validate
```

This route checks an MCP OAuth credential that a vault stores. Among the predefined Google Cloud IAM roles, `roles/claude.user` and `roles/claude.admin` include the permission. `roles/claude.viewer` is missing it, so a caller with only the Viewer role cannot run the check.